**So once Cloverleaf is hooked up to Claude, I can read the profile of anybody in the company, no restrictions?**

No, there is a limit. The Cloverleaf integration for Claude does let you search your organization and open a colleague's personality and coaching profile, and Cloverleaf lists this as a key feature covering "any colleague." That feature sits under a permission rule, though. Cloverleaf states that everything in the integration is permission-scoped, which means that only the people and insights you are already allowed to see in Cloverleaf are surfaced in Claude. A profile that is hidden from you in Cloverleaf stays hidden when you search through Claude.